**Signaling that an MCP tool failed**

*Upstream API is down. How should my Python MCP tool say so?*

Raise `ToolError` with a message that states what went wrong. In the Python MCP SDK (2.4.0 or higher in the weather server tutorial), the class is imported from `mcp.server.mcpserver.exceptions`. The tutorial's `get_alerts` tool, which looks up weather alerts for a US state, raises it in two cases: when the request to the National Weather Service returns no data, and when the returned data has no `"features"` key.

```python
from mcp.server.mcpserver.exceptions import ToolError

data = await make_nws_request(url)

if not data or "features" not in data:
    raise ToolError(f"Unable to fetch alerts for {state_code}.")
```

`make_nws_request` is the tutorial's HTTP helper, which returns `None` when a request fails, and `state_code` is the uppercased state, such as `CA`.